**The flag to disable color seems to have no effect**

If a Claude API command run with the `ant` CLI ignores a request to switch color off, inspect the environment for `FORCE_COLOR`. The `--no-color` flag cannot override that variable, and neither can `--color`; the only variable they override is `NO_COLOR`. The default behavior is to color standard output for a terminal and leave it plain otherwise.

```bash
ant models list --format json --no-color
```